A user of a manuscript-editing app chats with an agent in the morning, leaves for lunch, and returns an hour later. The developer, who hosts Claude Managed Agents (beta) sandboxes on Kubernetes with the `cma-sandboxes` Helm chart, notices that the session's pod has stopped and worries that the drafts are lost.

The stop is expected. The chart routes all messages of a session to that session's own sandbox, and it stops the pod once the session has been idle for 30 minutes. That duration is the default of the chart's `sandbox.idleTimeout` setting.

Drafts saved in `/workspace` survive, because that volume is kept until the session ends. When the writer sends another message, the chart starts a pod on the same volume, and the agent finds the files where it left them.